After a small config change, a property-listing generator lost its photo-description and pricing helper agents. The developer had only meant to stop the lead agent from consulting a second model, and had sent this as `multiagent` in an update:

```json
{"type": "multiagent_20261001", "advisor": {"type": "disabled"}}
```

In Claude Managed Agents (beta), that block removes the advisor only on agents already of type `multiagent_20261001`. This agent was still on the older `coordinator` type. A change of type replaces the whole `multiagent` block, so its `agents` list was dropped, and `subagents` and `workflows` took their defaults, which are on.

On a `coordinator` agent, the right removal is to resend the `multiagent` block, still of type `coordinator`, without the advisor entry in `agents`. If the advisor was the only entry, the update sends `"multiagent": null`.